**Q: With the Zoom CoBrowse SDK, the agent creates the session and the customer joins it, right? I built my endpoint that way.**

It works the other way around, according to the troubleshooting guide in the cobrowse-sdk skill of the Zoom plugin for Claude. The customer's start/share action is what creates the shareable context, meaning the PIN and session. The agent then joins using that PIN/session info. The guide lists your situation as a common issue: a developer builds an "agent creates session" endpoint and then finds that the customer flow seems to be what actually starts the share and generates the PIN. Treat the customer's start/share as the first step and the agent's join as the second.